**How do I stop Claude Code from offering our staff a menu of login options? On Claude for Government devices they should only see our sign-in.**

Set `forceLoginMethod` to `"gateway"` in the device's Claude Code managed settings. It replaces the command-line tool's sign-in choices with one screen, labeled **Cloud gateway**. For Claude for Government, where Claude Code is in early access, this key is required. It works together with `forceLoginGatewayUrl`, also required, which gives the address that the screen connects to:

```json
{
  "forceLoginMethod": "gateway",
  "forceLoginGatewayUrl": "https://<claude-for-government-host>/gateway-api"
}
```

This excerpt is not a complete file, since a required `env` block belongs alongside these keys. The settings are enforced only from a system file, a macOS configuration profile, or a machine-level Windows policy.